If the Zoom-hosted CoBrowse agent desk cannot find the pincode, the agent sees the message `Cobrowse code not found`. The pincode is the PIN with which an agent joins a customer's shared session in a Zoom CoBrowse SDK integration. The numeric code that accompanies this message, as recorded in the "Common Issues" file of the Zoom plugin's cobrowse-sdk skill, is `30308`.